# Troubleshooting: 400 errors from the Claude web search tool

These entries cover Messages API requests that include a `web_search` tool and are rejected with HTTP status 400.

## The error says web search is not enabled

**Symptom:** The whole request fails with a 400 `invalid_request_error`. No search result block comes back, so code that only looks for error codes inside search results never sees this problem.

**Cause:** An administrator disabled web search for the organization. The feature is on until someone turns it off.

**Fix:** Ask an administrator to check platform.claude.com/settings/capabilities in the Claude Console. Administrators can restrict the searchable domains there as well.

## The tool carries two domain lists

**Symptom:** A 400 appears after you add a blocklist to a tool that already has an allowlist.

**Cause:** `allowed_domains` and `blocked_domains` are mutually exclusive in a request.

**Fix:** Delete one of them. While editing, check the entry format: each entry is a bare domain, optionally followed by a path, with no scheme. Write `example.com` or `example.com/blog` and leave off `https://`.

```json
{
  "type": "web_search_20250305",
  "name": "web_search",
  "allowed_domains": ["example.com/blog"]
}
```

## The country code is rejected

**Symptom:** A 400 follows a change to `user_location`, the object that localizes search results.

**Cause:** The API refuses a `country` code that it does not support. The field takes a two-letter ISO 3166-1 alpha-2 code.

**Fix:** Send a supported code such as `US`. The neighboring `timezone` field has its own format, an IANA time zone ID such as `America/Los_Angeles`.